**I'm modelling a struct for one transparency log key. Which properties does it need, and in what encodings?**

Each `log_keys` entry from `GET /v1/compliance/transparency_log/keys` (Access Transparency, beta) has five strings:

```json
{
  "verifier_key": "axt.anthropic.com/25f6429a-3293-49bf-afed-cb312911554b+<key_hash>+<base64 key>",
  "key_hash": "<8 lowercase hex digits>",
  "fingerprint": "<64 lowercase hex digits>",
  "algorithm": "ecdsa_p256_sha256",
  "public_key": "<base64 DER SubjectPublicKeyInfo>"
}
```

`verifier_key` is a C2SP note-verifier string in the form `<origin>+<key_hash>+<base64 key>`. `fingerprint` is the SHA-256 of the DER `SubjectPublicKeyInfo`, and `public_key` is that same structure in base64. `algorithm` takes values such as `ecdsa_p256_sha256` or `ml_dsa_65`. Have your verifier skip any key whose algorithm it does not support.